At a regional credit union, the developer of a loan-FAQ chatbot already manages every permission through AWS policies and would rather not maintain a second system to decide who may call Claude. Claude Platform on AWS fits this habit because its access control is AWS IAM. Each API route corresponds to an IAM action, and all of those actions live under the service prefix `aws-external-anthropic`. Sending a message through `POST /v1/messages`, for instance, is governed by `aws-external-anthropic:CreateInference`. The developer therefore grants or denies Claude routes in AWS policies, one action at a time. For common access patterns, managed policies are available, among them `AnthropicReadOnlyAccess` and `AnthropicInferenceAccess`, so the chatbot's permissions do not always need to be assembled by hand.